**Decision guide: can this organization use Claude Opus 5.6 under Legacy ZDR?**

Holding a legacy zero data retention (Legacy ZDR) arrangement with Anthropic doesn't by itself extend that arrangement to Claude Opus 5.6. Eligibility varies by organization. The cases below don't govern requests that use Enterprise Frontier Safeguards (EFS, a separate arrangement whose ZDR is in beta) or apps that use App Attest. For everything else, follow the first case that matches.

**1. A platform that offers Claude to its own customers.** The account team confirms eligibility, and the platform accepts the Platform Zero Data Retention terms unless terms signed earlier cover the model. If the account team confirms that the platform has only non-promptable offerings, those offerings don't need the terms.

**2. Access through a cloud provider.** Ask the account team whether the model is usable there with zero data retention. Without confirmation from Anthropic, use 30-day retention. Amazon Bedrock customers can also have AWS confirm eligibility.

**3. An organization with an Anthropic account team.** Ask the team to confirm eligibility.

In cases 2 and 3, confirmation from the Anthropic account team is enough for internal use and non-promptable offerings, with no additional terms to sign with Anthropic. Promptable offerings need the Platform Zero Data Retention terms first, unless already signed terms cover Claude Opus 5.6.

**4. No account team.** Apply in the Verification Portal, unless the organization already qualifies for EFS. Some applicants are not approved, and for an organization that has to apply, the existing arrangement covers the model only after Anthropic approves the application.

Whichever case applies, eligibility might not reach requests made under the Cyber Verification Program. That program has its own rules for Legacy ZDR, which need a separate check.